During a hackathon, Lucía threw a skill into a folder called `demo-tools` and started Claude Code pointing at it. She never wrote a file giving the bundle a name, yet it showed up as `demo-tools`.

```bash
claude --plugin-dir ./demo-tools
```

This is how Claude Code handles a plugin with no manifest. The manifest is the file `.claude-plugin/plugin.json`, which names and describes a plugin. When a plugin is loaded with `--plugin-dir` and has no manifest, Claude Code names the plugin after its directory. To choose the name herself, Lucía adds `demo-tools/.claude-plugin/plugin.json` with a `name` field, which is required in a manifest, shouldn't contain spaces, and becomes the prefix on the plugin's skills and agents. The directory-name fallback differs from passing a folder of several plugins, where each subfolder needs a manifest to load.